"Agent once, Session every run" is the mandatory flow of Claude Managed Agents (beta). An agent is a persisted config, and every session references a `/v1/agents` object that already exists. The agent is therefore created a single time, its ID is stored, and that ID is reused whenever a new session starts.

```
POST /v1/agents      (once; store the ID)
POST /v1/sessions    (every run; reference the stored ID)
```